Two different failures can follow a mention of Claude in Slack when testing Claude Tag (Team and Enterprise plans), and each points to its own cause. Silence means the channel isn't covered, so look for the workspace on the **Channels** tab under **Claude's access** at `claude.ai/admin-settings/claude-tag`. An unfinished launch produces a message instead: when setup stopped short of completing **Launch Claude Tag**, the mention brings back a notice beginning "Claude isn't on in this channel yet".